**Keep real accounts off simulators that Claude uses**

Avoid signing in to a real account on any simulated iPhone or iPad that Claude works with. The screenshots Claude takes go to Anthropic, where your normal conversation retention settings govern how they're kept. Pictures aren't the only thing Claude can get from the device: app debugging data, including the text of on-screen elements, can reach it too. Both come with granting Claude access to a device in the iOS Simulator pane, the public beta feature of Claude Code Desktop on macOS.